A QA automation company has an agent that writes long bug reports through its own `file_report` tool. Requests worked until a developer added a browser use toolset entry so the agent could check web pages. Since then the Claude API rejects them.

The cause is a header the service has been sending: `fine-grained-tool-streaming-2025-05-14`. This beta header switches on fine-grained tool streaming, which delivers tool input without server-side buffering or JSON validation, for tools that leave `eager_input_streaming` unset. It cannot be combined with a computer use or browser use toolset entry, and the API rejects any request that sends both.

The developer removes the header and sets `eager_input_streaming` to `true` on the user-defined tools that need quick delivery, here `file_report`. The per-tool field replaces the header, so reports keep streaming as Claude writes them on a request with streaming enabled.